**Turning a raw Zoom frame into something on screen**

Displaying a raw frame from the Zoom Video SDK on Windows is the app's own job: it converts YUV to RGB, then draws the result to the window using GDI, DirectX, OpenGL or a similar system. The inputs are a width, a height and the Y, U and V buffers.

```cpp
int width = data->GetStreamWidth();
int height = data->GetStreamHeight();
char* yBuffer = data->GetYBuffer();
char* uBuffer = data->GetUBuffer();
char* vBuffer = data->GetVBuffer();
```

In the partner-built Zoom plugin in Anthropic's knowledge-work-plugins GitHub repository, `data` is the `YUVRawDataI420*` received by the `onRawDataFrameReceived` callback.